**Q: I'm new to this and don't want to design a policy hook from nothing. Does Anthropic's quickstarts repo have a worked example for OpenShell?**

Yes. Beside the NVIDIA OpenShell demo in anthropics/claude-quickstarts sits a directory named `openshell-policy/`, reached from the demo as `../openshell-policy/`. It is a policy hook, meaning a program that the demo's `on-work.sh` calls through `ON_WORK_HOOK` to decide a session's sandbox policy instead of using one `policy.yaml` for all sessions.

This hook grows, promotes and shrinks the policy for each kind of agent, and it does so inside a signed ceiling. Every change is decided by `openshell-prover`, the tool installed with OpenShell that checks one policy allows nothing a second, boundary policy does not.